`govtribe-deep-dive` is a skill in the GovTribe plugin for Claude that is meant for an evidence-backed deep dive on a single subject in GovCon, short for government contracting. That subject can be one record, agency, vendor, program or jurisdiction. The skill's description in the Claude marketplace also sets a limit on its scope: "Do not use for broad market scans or proposal drafting."